Five skills in the Claude for Manufacturing plugin could each have made up their own idea of the page a run reports into. To prevent that, the plugin keeps one definition for all four pages: Sales, Quality, Operations and Supply Chain. Each chain points to its destination through a line labelled `Command center:`, and the single description of what such a page looks like lives in the shared file `command-center.md`.